`*.<tunnel-domain>` is the wildcard entry required in the subject alternative name (SAN) of an MCP tunnel's server certificate (MCP tunnels are a Claude Platform research preview). The tunnel proxy listens on plain WebSocket, and this certificate serves the inner TLS carried inside that stream. When generating the certificate manually, Anthropic's extension file lists the bare domain followed by the wildcard:

```text
subjectAltName = DNS:${TUNNEL_DOMAIN},DNS:*.${TUNNEL_DOMAIN}
```